Checking a repository's dependencies every week is the sort of job that fits a cron schedule. The Claude Managed Agents beta can run an agent on such a schedule, with the option to pause it, an auto-pause behavior, and deployment budgets that limit spending. The objects you work with are deployments and deployment runs. Together they make up the feature named scheduled deployments.